**I use server-side fallback with streaming and Resumable Messages. What happens to the output of the model that refused, and how do I keep block indexes straight?**

When a Claude API request combines server-side fallback with Resumable Messages (beta, header `resumption-2026-10-08`), the refusing model's complete blocks remain in `content`. An incomplete block doesn't remain, so clear it from your display.

While streaming, watch how each block closes. Any block that closes with `incomplete: true` should be left out of the content you assemble. The `fallback` block then takes that block's `index`. For instance, if the block at index 2 closes with `incomplete: true`, drop it, and expect the `fallback` block at index 2.